**Does Claude Desktop have a timeout setting for inference streams that go quiet? What's it called?**

The managed configuration key is `inferenceStreamIdleTimeoutSec`, an integer that sets the stream idle timeout. Claude Desktop added it in v1.44121.1, released 2026-09-02. That full name is the one to use for MDM (device management) deployment by plist or registry. When configuration comes as JSON, from a local file or from bootstrap remote configuration, the `inference` prefix becomes the parent object and the path is `inference.streamIdleTimeoutSec`. Replace the placeholder with your integer:

```json
{
  "inference": {
    "streamIdleTimeoutSec": "<integer>"
  }
}
```